"Action + Understanding" is the name that the cookbook-audit skill gives to the content philosophy of Anthropic Cookbooks. The skill lives at `.claude/skills/cookbook-audit/SKILL.md` in the anthropics/claude-cookbooks GitHub repository and is used to audit cookbook notebooks against a rubric. Under this philosophy, a cookbook is primarily action-oriented, and it brings in understanding strategically. The skill adds that the approach is informed by the Diataxis framework.